**Rebuilding one user's Office agents session on Claude.ai**

To replay a user's session from custom OpenTelemetry collector data on a Claude.ai deployment of Office agents:

1. Isolate the person and session using `user.email` or `user.account_uuid`, plus `session.id`.
2. List the turns chronologically by sorting `agent.query` spans on start timestamp.
3. Read each turn's prompt in `user.message` and its file in `document.url`.
4. Follow the actions through the nested `agent.tool_execution` spans in timestamp order, where the attempt is `tool.input`, the result is `tool.output`, and explicit approval shows in `tool.accept_decision`.

Amazon Bedrock, Google Vertex AI and gateway deployments lack the two user identity attributes.